**I tried importing `Request` straight from `anthropic.types.message_create_params` for a Claude batch. Isn't that where it lives? A full two-request example in Python would help.**

That module supplies `MessageCreateParamsNonStreaming`, the type for a request's parameters. `Request`, the type for one batch entry, comes from `anthropic.types.messages.batch_create_params`. This Python SDK example submits two Claude Opus 5.6 requests to the Message Batches API:

```python
import anthropic
from anthropic.types.message_create_params import MessageCreateParamsNonStreaming
from anthropic.types.messages.batch_create_params import Request

client = anthropic.Anthropic()

message_batch = client.messages.batches.create(
    requests=[
        Request(
            custom_id="my-first-request",
            params=MessageCreateParamsNonStreaming(
                model="claude-opus-5-6",
                max_tokens=1024,
                messages=[{"role": "user", "content": "Hello, world"}],
            ),
        ),
        Request(
            custom_id="my-second-request",
            params=MessageCreateParamsNonStreaming(
                model="claude-opus-5-6",
                max_tokens=1024,
                messages=[{"role": "user", "content": "Hi again, friend"}],
            ),
        ),
    ]
)

print(message_batch)
```

Each `Request` pairs a unique `custom_id` with `params`, which holds ordinary Messages API parameters. Both requests are processed asynchronously.